**`resource` with AD FS**

For AD FS, the `resource` attribute of Claude Desktop on 3P's `inferenceGatewayOidc` key (deprecated, still working) must be one of the relying-party trust's identifiers. The app sends a value with no scheme as `https://<value>`, which means a plain name or GUID does not match. Add an `https://…` or `urn:…` identifier to the trust and enter that identifier. The attribute is only for `bearerTokenType` set to `access_token`, and changing it makes users sign in again.

```json
"bearerTokenType": "access_token",
"resource": "urn:<identifier>"
```